An engineering VP was once recommended for a workshop meant for knowledge workers, and an Anthropic seller pointed out the mismatch. The fix was a rule comparing each contact's title with the event's intended audience and silently leaving out those that don't fit. Similar rules stop retail accounts from getting finance dinner invitations, through an industry gate, and give new sellers with no accounts a brief welcome note rather than an empty message. All belong to the prompt behind Adam Ward's weekly sales digest, built with Claude Code.